Dynamic workflows, the Claude Code feature that runs many parallel subagents in one session, are generally available in the Claude Code CLI, Desktop, and the VS Code extension. The plans covered are Pro, Max, Ultra, Team, and Enterprise. The feature is also generally available on the Claude API, on Amazon Bedrock, on Vertex AI, and on Microsoft Foundry.